**Design note: model and permission mode for Claude Code Desktop scheduled tasks in an organization**

A scheduled task in Claude Code Desktop has its own permission mode and model, both selected in the toolbar of the instructions box when the task is created. Leaving the permission mode as it is makes runs use your Claude Code settings.

The model menu reflects an organization's choice under two conditions: **Only on this computer** is on, making the task local, and your account can use a model that the organization set in managed settings. The button then shows **Default** with that model's name. An organization that set Sonnet 4.6 produces **Default · Sonnet 4.6**. Where Desktop can't name the model, the button reads **Default · Set by admin**.

Keeping **Default** tells Desktop to start runs with the organization's model. One exception applies: a catch-up run that starts as the app opens can use the runtime default for your account instead, so **Default** does not guarantee the organization's model on every run.

To find the name behind **Default · Set by admin**, create the task and click **Run now** on its detail page, which runs it at once. Open the session for that run and read the row under the prompt box, where the model's name appears.

The same detail page has a pencil icon that opens the **Edit** form. There you can rewrite the **Description** that Desktop filled in from your instructions, select **Worktree**, or change the schedule to **Manual** or **Custom**.